A house painter has not seen behind the old wallpaper in a client's hallway. He can quote the job, but he wants to know how much his guess could cost if the walls turn out worse than expected.

The proposal-builder skill in Anthropic's Small Business plugin addresses this in its output template, the format for the review message Claude shows the owner. Under the heading "Open assumptions," every item pairs an assumption with what happens if it is wrong, stated in dollars:

```
- <assumption> — <what happens if it's wrong, in dollars>
```

The template's made-up worked example, a quote for five rooftop units, shows the pattern: "Roof access by existing ladder. If a crane is needed, add USD 1,800." In the painter's review, the assumption about the walls would sit beside its dollar consequence in the same way.